**SDK naming reference: tag filters, tag keys and organization filters**

Three names in Claude's usage and cost reporting change spelling between SDK languages. Reports by project and tag are in beta under the header value `analytics-usage-cost-2026-08-24`.

| Name | Java | PHP | C# | Go |
| --- | --- | --- | --- | --- |
| `claude_apps` | `claudeApps` | `claudeApps` | `ClaudeApps` | `ClaudeApps` |
| `allow_on_chats_and_sessions` | `allowOnChatsAndSessions` | `allowOnChatsAndSessions` | `AllowOnChatsAndSessions` | `AllowOnChatsAndSessions` |
| `organization_ids` | `organizationIds` | `organizationIDs` | `OrganizationIds` | `OrganizationIDs` |

`claude_apps` selects chat and session tags. It takes the place of `claude_project` in a tag group-by or filter. With an SDK or the `ant` CLI, it's the level inside the `tags` filter (`--tags` in the CLI, `Tags` in C# and Go) that holds each key and its values:

```json
{"claude_apps": {"cost_code": ["CC-4410"]}}
```

The SDK or CLI turns that into `tags[claude_apps][cost_code][]=CC-4410` in the URL, so the key and the value can appear in request logs even though you never wrote the URL yourself.

`allow_on_chats_and_sessions` is a field in the List Project Tag Keys response. When it's `true` for a tag, members can add that tag to chats and sessions. The call takes an Enterprise Admin API key with the `read:project_tags` scope.

`organization_ids` (`organization_ids[]` in cURL) matters with a parent organization's key, which reports across child organizations. Grouping by `claude_project_id` or filtering by `claude_project_ids` works only if every organization that the request reads has access to project tags, and otherwise returns a `400` error. Listing the organizations that do have access leaves out the one that doesn't.

Note the casing of the last row: Java and C# end in `Ids`, while PHP and Go end in `IDs`.